**We use Enterprise Frontier Safeguards with Claude, and we've just been approved for the Cyber Verification Program too. Can I follow the ordinary steps for enabling it on our linked cloud accounts?**

Check before you do. Ordinarily, an approved organization turns on the program's access levels for each linked AWS account or Google Cloud project under **Access on linked accounts** on the program's page in Anthropic's Verification Portal. With Enterprise Frontier Safeguards (EFS) in the picture, some platforms need different steps.

Read "Use the Cyber Verification Program with Enterprise Frontier Safeguards" first to see whether your platform is affected. For what each platform needs in general, the Claude Help Center's Cyber Verification Program article has a part titled "What to do after you're approved."